When a self-hosted Claude Managed Agents server uses the `oauth_exchange` supplier for model gateway tokens, it must authenticate to the HTTP callback that returns its signed assertion. One method is a client certificate: put its path in `inference.credentials.assertion.auth.cert_file`, and the private key's path in `inference.credentials.assertion.auth.key_file`. The other is a bearer token stored in a file, located by `inference.credentials.assertion.auth.token_file`. Select the certificate method with `mtls` or the token method with `bearer_file` in the required `inference.credentials.assertion.auth.type`.